`agent.custom_tool_use` is the event a Claude Managed Agents (beta) agent emits when it calls a custom tool, a tool that your own code runs. A Model Context Protocol (MCP) tool wrapped as a custom tool is called the same way as any other. After the event is emitted, the worker inside your self-hosted sandbox forwards the call, if it is allowed, over its open MCP session to the server on your network. The worker then posts the server's response as the `user.custom_tool_result`.